**`"type": "tool_definition"`: what it overrides**

`{"type": "tool_definition", "definition": {...}}` is the `tool` value that lets a `tool_addition` block redefine a Claude API tool under beta header `inline-tools-2026-09-15`. From that message onward, the new definition takes the place of the earlier one with the same name, and the `tools[]` array is resent exactly as it was first sent. The computer use and browser use tools are excluded during the beta; they are declared in `tools` and added by reference.

```python
{"role": "system", "content": [
    {"type": "tool_addition", "tool": {"type": "tool_definition", "definition": {...}}},
]}
```